**Which version and beta header values go with streaming session events on Amazon Bedrock? I don't want to guess the dates.**

Anthropic's example request for Stream Events, the endpoint that streams a Managed Agents session's events on Amazon Bedrock, sends these two headers:

```bash
-H 'anthropic-version: 2026-10-21' \
-H 'anthropic-beta: managed-agents-2026-04-01'
```

The dates differ, so take care not to swap them: `2026-10-21` is the value of `anthropic-version`, while `managed-agents-2026-04-01` is the value of `anthropic-beta` and names the Managed Agents beta. Both headers are listed as optional for `GET /anthropic/v1/sessions/{session_id}/events/stream`. `anthropic-version` takes a string and `anthropic-beta` takes an array of beta values. Copying the two lines above makes your request match the example.